**We run one lookup tool against every store in a chain, and latency climbs with each store we add. Which Claude API feature fits that kind of job?**

Use programmatic tool calling with a batch loop. Claude writes one script in a code execution container, and that script awaits your tool once for each item. A job that needed N round trips through the model, one per store or per sales region, then needs 1. Your client still supplies each tool result when the script pauses, but the loop itself advances in code.

To enable it, include the code execution tool at version `code_execution_20260120` or later and add `"allowed_callers": ["code_execution_20260120"]` to your tool definition. Choose a supported model such as Claude Opus 5.6 (`claude-opus-5-6`). Claude Haiku 4.5 accepts that tool version but doesn't support programmatic tool calling.